# Troubleshooting: a removed plugin still works in Claude Desktop

**Applies to:** Claude for Government, for plugins that a tenant administrator or organization owner delivered from the **Plugins** card under **Settings > Config**.

**Symptom:** You removed a plugin, but a member can still use it.

**1. Confirm that the removal was saved.** Removing a plugin takes two actions: clicking its remove icon and saving the change. Claude for Government then stops delivering it.

**2. Allow for the sync.** The plugin leaves a member's Claude Desktop the next time the app syncs the organization's plugin list. That sync happens when Claude Desktop starts and periodically while it runs, so you have nothing to push from the admin portal.

**3. Ask whether the work was already open.** Once the sync has happened, a new chat, task or Code session has no access to the plugin. One that was already open is a different case. To stop the plugin there, have the member fully quit Claude Desktop and reopen it.

**4. Check the Claude Desktop version.** Versions earlier than 1.46388.1 do not drop the plugin at the sync. They keep it until the member removes it, and that includes its hooks, the actions a plugin author sets to run automatically on the member's machine at defined points in a session. On those versions, ask the member to remove the plugin.